`cache_creation_input_tokens`, found under `usage` in a Claude Messages API response, is the field to check after a prompt cache pre-warm (a `max_tokens: 0` request) to confirm that a cache write occurred. In this excerpt from an example `claude-opus-5-6` pre-warm response, with a default `{"type": "ephemeral"}` breakpoint, 5120 tokens were written with the 5-minute lifetime and none were read from cache:

```json
"usage": {
  "input_tokens": 8,
  "cache_creation_input_tokens": 5120,
  "cache_read_input_tokens": 0,
  "cache_creation": {
    "ephemeral_5m_input_tokens": 5120,
    "ephemeral_1h_input_tokens": 0
  }
}
```